"What do I show users when the check finishes?" A developer of an aquarium-care app is designing the screen that follows an agent's work on a tank maintenance schedule, and needs to know what the review step hands back.

In Claude Managed Agents (beta), an outcome pairs a goal with a rubric, the markdown document of scoring criteria, and a grader evaluates the agent's artifact against it. The grader's output is an explanation, in one of two forms. It either summarizes which criteria passed and which failed, or it confirms that the artifact satisfies the rubric. For the schedule, the first form might report that the water-change criterion passed while the filter-cleaning criterion failed. The screen should allow for both forms. The same feedback is handed back to the agent, which uses it for the next iteration.